**What must never reach the client in a Zoom UI Toolkit app**

Authentication for the Zoom UI Toolkit relies on Zoom Video SDK auth, and one Video SDK credential has to be kept away from the client. Claude's partner-built Zoom plugin, hosted in Anthropic's knowledge-work-plugins GitHub repository, has the server generate short-lived tokens and return those to the browser. The credential that its UI Toolkit environment-variables reference warns developers to hold back from the client is `ZOOM_VIDEO_SDK_SECRET`.